**Which permission policy fits a new custom tool in Claude Managed Agents?**

Three questions settle the choice for a new custom tool that your application executes for a Claude Managed Agents agent. Must a person approve each call? Are the effects impossible to undo? Should relayed end-user text be insufficient on its own to trigger the tool? A yes to any of them points to this setting:

```json
"permission_policy": { "type": "always_ask" }
```

When none applies, and the client reads `evaluated_permission` on `agent.custom_tool_use` events and acts on it, the recommendation is `auto`.